**Q: What exactly do I get with "Ask every time" on a Claude saved login, and what happens if I lose my passkey?**

"Ask every time" is the default permission mode for saved logins, the beta feature that lets Claude sign in to websites for you (rolling out gradually on Pro, Max, and Ultra plans in the US). You approve each sign-in with your passkey, and the stored password is encrypted and locked with that passkey. Scheduled tasks need your approval to sign in each time as well.

If the passkey is lost, you have to enter the site's password again. Note that approval covers signing in: after Claude is signed in, it can stay signed in without another prompt.